The director of a three-person family fund has no engineers and nobody trained in finance. He assumes that advanced analysis of applicants' financial statements is reserved for funders who employ large technical teams.

Anthropic's case study on the Patrick J. McGovern Foundation (PJMF) describes a different aim. PJMF keeps humans in the loop, building AI tools that augment human expertise and do not replace it. The case study says this philosophy makes sophisticated analytical capabilities accessible to organizations of all sizes, not just those with large technical teams.

Grant Guardian, PJMF's Claude-powered tool for reviewing nonprofit finances before grants are awarded, is an example. Sabra Williams, IT Manager at the United Way of Greater Philadelphia and Southern New Jersey, said that a user uploads the documents and gets a report "easily interpretable to all, even those without an extensive finance background."